A sneaker-release tracker loops over every response from Claude and deletes the raw search material before passing the rest downstream. The API can do that trimming.

On the web search tool in the Messages API, version `web_search_20260318` and later accept `response_inclusion`:

```json
{"type": "web_search_20260318", "name": "web_search", "response_inclusion": "excluded"}
```

It concerns dynamic filtering, where Claude searches from inside code execution. With `"excluded"`, the response omits the nested `server_tool_use` and result block pairs whose results a completed code execution call in that same response consumed. The default, `"full"`, keeps them.

Two kinds of results always arrive in full: those from direct calls, and those from code execution calls that paused before completing. The API returns them so that they can be sent back in the next request, which means the tracker should stop deleting blocks indiscriminately. Token usage does not change.